Remote Control lets you use the MCP skills of an interactive Claude Code terminal session from a phone or browser. Connect to the session over Remote Control, then ask Claude to use a skill. In Claude Code v2.1.332 or later, you can also send the skill's command, such as this one for the `pdf` skill of a server named `docs`:

```text
/docs:pdf report.pdf
```

A skill whose command is sent over Remote Control can load without approval.